**Update Bundle Repositories and access that a read does not return**

Update Bundle Repositories, in Anthropic's beta Organization API, replaces the GitHub repositories a Claude Tag Bundle grants Claude write or read-only access to.

```
POST /v1/organizations/claude_tag/bundles/{bundle_id}/repositories
```

A read of the Bundle's repositories does not return every kind of access, and the update leaves that unreturned access as it is. There is one exception: adding `owner/*` removes access to a repository that Claude's GitHub App no longer reaches in that GitHub organization.